Parsing code for Claude API responses shouldn't assume that every server tool call comes paired with its outcome. One response can ask your code to run a client tool through a `tool_use` block and also contain a server tool call that hasn't finished, with its result block due in a later response. You can recognize the unfinished call by its shape: a `server_tool_use` block for which the response holds no result block.